**Q: Watch died mid-run in Claude Code: `a deny rule now blocks a command that the watch runs`. Where do I find the rule?**

Type `/permissions` in a terminal session, or open your settings files and look there. The watch, meaning Claude's ongoing work on a pull request after `/ship`'s review or `/steward`, stops when a deny rule covers one of the commands it uses. On versions before v2.1.331, the same reason reads `a deny rule now forbids a command that the watch runs`. Once you've found the rule, remove it only with the agreement of whoever set it. A rule in managed settings is one to take to your administrator.